**My SaaS product calls Claude for hundreds of client companies. How would Anthropic know which client sent a given request, and why should I tell them?**

User profiles do this. Anthropic launched them on October 20, 2026, with the `/v1/user_profiles` endpoints, supported in the SDK and the `ant` CLI. A profile lets you tell Anthropic which of your end customers each API request is for.

The benefit concerns safety enforcement. If you operate a platform or gateway, or resell API access, an enforcement action can then apply to one end customer instead of your whole organization.

A day later, on October 21, 2026, profiles gained two fields, `enforcement_status` and `enforcement_actions`, which show whether Anthropic has restricted or banned that customer.